Clinical Insights, the Claude Haiku 4.5-powered feature in Elation Health's electronic health record, offers customizable buttons that clinicians can click before a visit, such as "Summarize last three visits" or "search for a condition." Claude then synthesizes the most relevant information, including recent assessments, treatment changes, lab trends, vitals and follow-ups. The result is a concise summary with citations back to the underlying notes, labs and problem list entries.